**Q: What due diligence should I do before putting money into something that claims to offer Anthropic stock?**

Anthropic strongly encourages two steps, both taken before you invest. First, check whether the offering is legitimate by verifying it through official regulatory databases. Second, seek independent legal and financial advice. These checks matter because Anthropic's preferred and common stock carry transfer restrictions under its bylaws, and a sale or transfer that the Board of Directors has not approved is void and will not appear on Anthropic's books and records. Anthropic's general position is that an offer to participate in an investment in the company, even indirectly, should be assumed invalid. Its public guidance on this topic is general information and does not count as legal or financial advice.